**Who exactly shares a Claude prompt cache? We deploy on several clouds.**

*I'm estimating cache writes per environment and need the boundaries.*

The outer boundary is the same everywhere: two organizations never share a cache, even when their prompts are identical. Inside one organization, the answer depends on the platform:

- **Claude API, Claude Platform on AWS, Microsoft Foundry:** caches are also isolated between workspaces, and each workspace builds its own.
- **Amazon Bedrock, Claude Models on Google Cloud (Google managed):** caches are isolated by organization only.

For your estimate, sending one system prompt from three Claude API workspaces means three separate caches, each needing its own write before it can be read. Keep the two AWS offerings apart in your spreadsheet, since Claude Platform on AWS isolates by workspace while Amazon Bedrock does not.